If you don't want your claude.ai connectors showing up as MCP servers in Claude Code's terminal, VS Code, JetBrains or Agent SDK sessions, one boolean setting removes every connector that Claude Code retrieves from claude.ai. It works from whichever settings scope you put it in. It does not reach connectors delivered by a cloud host, so a cloud session keeps them. The setting is `disableClaudeAiConnectors`, written as `"disableClaudeAiConnectors": true`.